The component more-gohighlevel-tools extends Beauty Salon CRM by MakeBox, a Claude plugin, past its salon focus. It can read or change any part of GoHighLevel, a CRM the plugin works with, other than salon work, and it can show everything MakeBox is able to do there. Its intended use is the case where no other installed skill fits the request.